A hook error from `helm install` during a programmatic-access MCP tunnel deployment means the pre-install Job did not complete. In Anthropic's chart for MCP tunnels, which are in research preview on Claude Platform, that Job is the setup component, the piece that exchanges the cluster's ServiceAccount token through a federation rule. One known way for that authentication to fail is an audience mismatch, such as `api.anthropic.com` in the chart and `https://api.anthropic.com` in the rule. For diagnosis, consult the troubleshooting topic on setup component authentication failures.